# Glossary: terms around an agent's `model` field in Claude Managed Agents

**Agent.** A persisted, versioned configuration created at `/v1/agents`. Sessions reference it by ID. Its required `model` field is either a bare model ID string or an object.

**Object form of `model`.** An object holding the model `id` plus up to three optional settings: `effort`, `speed` and `inference_geo`. Two of them depend on a model feature. `speed` selects fast mode and applies only to a model that has fast mode, and `inference_geo` works only on a model that supports geographic inference pinning.

**Effort level.** The value of `effort`. The named levels are `low`, `medium`, `high`, `xhigh` and `max`, and a given model may support only some of them. The level can be written as a string or as an object:

```json
{"id": "claude-opus-5-6", "effort": "high"}
```

```json
{"id": "claude-opus-5-6", "effort": {"type": "high"}}
```

**Inference geo pin.** An `inference_geo` value that fixes which geography serves the agent's model requests. Exactly two values exist, `"us"` and `"global"`.

**Unpinned agent.** An agent whose `model` has no `inference_geo`. The geography is then resolved request by request: each model request follows the workspace's default inference geo as it stands when that request is served.

**Coordinator and roster.** In a multiagent setup, the coordinator agent works with a roster of member agents.

**Geo-uniform roster.** The rule that a multiagent setup cannot mix geographies. The coordinator's pin and the pin of every roster member must be one and the same value, or all of them must be unset. A coordinator on `"us"` with a member on `"global"` breaks the rule, and so does a pinned coordinator with an unpinned member.